**The Helm error `no matches for kind "SandboxTemplate"`**

`no matches for kind "SandboxTemplate"` is the error that `helm upgrade` returns for the self-hosted Claude Managed Agents sandbox chart when GKE removed the Agent Sandbox `v1alpha1` API before the environment was switched to `v1beta1`. The remedy is to reinstall the sandbox chart, which runs the dispatcher and the sandbox pods. Do this only after the cluster stops listing `v1alpha1` among its API versions:

```bash
kubectl api-versions | grep agents.x-k8s.io
```